An application that keeps Claude Files API IDs in its own database may want to show a readable label, such as the file's name and byte count, beside each record. With the ID already in hand, a single lookup supplies both values, and in the TypeScript SDK that lookup is `client.files.retrieveMetadata`. It requires SDK 0.119.0 or later and sends no beta header. The Files API can't be used through Amazon Bedrock or Google Vertex AI.

```typescript
import Anthropic from "@anthropic-ai/sdk";

const client = new Anthropic();

async function label(fileId: string) {
  const meta = await client.files.retrieveMetadata(fileId);
  return `${meta.filename} (${meta.size_bytes} bytes)`;
}
```